Can a Claude API application adjust how much effort the model applies without paying for a cache miss? It can on models with per-message effort, by placing the change in a `role: "system"` message within the `messages` array, which preserves the cached prefix. Writing out the default value is also harmless, because the API treats it like no setting at all. Outside those cases, cached message blocks are at risk, along with cached tools and system content on some models, whenever `output_config.effort` takes a different value.